`docker compose logs -f cma-server` reads the server log of a self-hosted Claude Managed Agents Docker Compose stack:

```bash
docker compose logs -f cma-server
```

Use it when the readiness check stays `degraded` or every turn fails. One known cause comes first: starting the stack in a terminal where `ANTHROPIC_BASE_URL` is `http://127.0.0.1:8400` makes the server call itself. When that isn't what happened, the server log shows what failed.